An LLM gateway that already accepts the per-turn control value, `per-turn-control-2026-07-01`, may see more in the `anthropic-beta` header once users move to Claude Desktop 20.24353.0 or a later version of Claude Desktop on 3P. The same sessions, which run newer models such as Claude Sonnet 5.5 without `toolSearchEnabled` set to `false`, can add two thinking values. Their names are `thinking-display-updates-2026-08-18` and `thinking-token-count-2026-05-13`.